**Q: I keep seeing Hume AI listed among Anthropic's customers. What does it actually do with Claude?**

Hume AI builds voice interactions on top of it. According to Anthropic's Hume AI case study, the company uses Claude to power natural, empathetic voice conversations, and those conversations help Hume's own customers build trust with their users. The case study names three areas where this happens: healthcare, customer service, and consumer applications. The conversations run through EVI, Hume's flagship voice-to-voice AI platform, which Hume integrated with Claude. Hume was founded in 2021 by Alan Cowen to advance emotionally intelligent AI.